A head of analytics keeps a list of projects that were always rejected as too tedious to be worth the effort, and she wants to know whether other companies are reopening such lists. As of October 2025, Brex was preparing to. According to Anthropic's article on Brex and Claude Code, its Data team was preparing to tackle previously untouchable projects, such as analyzing trillions of credit card transaction itemization data points, work too tedious to justify before Claude Code made it feasible. The team was also developing role-specific agents, including one to power RevOps tasks. Brex's Product AI team envisioned more sophisticated context management, in which documentation updates itself automatically and context remains decentralized yet accessible. These were plans and work in progress at that date, not finished results.